**How to debug a server-side fallback response on the Claude API**

With server-side fallback (beta, header `server-side-fallback-2026-07-01`), a request that sets `fallbacks` may be handled by more than one model, while you receive just one response. Three checks show what happened and whether your configuration is sound.

**1. Reconstruct the attempts.** Open `usage.iterations` in the response. Every model that ran appears there, in sequence. Next, read the `fallback` blocks: they tell you which category each refusal fell under. Together the two fields answer who ran and what kind of refusal occurred along the way.

**2. Compare your list with the permitted one.** A model's permitted fallback targets are in its `allowed_fallback_models` field. Retrieve the model you requested, sending the `server-side-fallback` beta with the call:

```text
GET /v1/models/{model}
```

For a request to Claude Opus 5.5, the path is `GET /v1/models/claude-opus-5-5`. Check each entry in your `fallbacks` list against the returned `allowed_fallback_models`. An entry outside that list produces a 400 `invalid_request_error` saying that it "is not a valid fallback target".

**3. Escalate with the right evidence.** When the attempts and the list don't explain the behavior, contact support. Include two items: the request ID and the `stop_details` from the response.

For instance, if an answer arrives from a model you didn't expect, start at step 1, since `usage.iterations` shows the sequence of models that led to it.